**Q: Are there sample numbers for rate-limiting an authless MCP server that gets both claude.ai traffic and direct clients?**

The abuse-protection reference in the `build-mcp-app` skill of Anthropic's `mcp-server-dev` plugin gives a tiered token bucket in TypeScript. A token bucket holds up to a set capacity and refills at a fixed rate.

```ts
const ANTHROPIC_CIDRS = ["160.79.104.0/21", "153.61.216.0/21", "2607:6bc0::/48"];
const TIERS = {
  anthropic: { capacity: 600, refillPerSec: 100 }, // shared pool
  other:     { capacity: 30,  refillPerSec: 2   }, // per-IP
};
```

`ANTHROPIC_CIDRS` lists Anthropic's egress ranges, which carry claude.ai traffic. The `anthropic` tier is one shared pool with `capacity: 600` and `refillPerSec: 100`. The `other` tier applies per IP, with `capacity: 30` and `refillPerSec: 2`. The reference treats this limiter as a per-replica backstop.